**Q: My understanding is that Claude Community Ambassadors aren't paid, but also don't pay anything to take part. Is that right?**

That's correct. Anthropic states that the Claude Community Ambassadors program doesn't include direct payment. The benefits it lists instead are event sponsorship, API credits, networking, swag and recognition. On the cost side, Anthropic says event sponsorship, API credits, swag and resources are all provided at no cost to the Ambassador. An Ambassador therefore receives support for running events and building demos, plus connections and recognition, but no direct payment from Anthropic for the role.